Requests from a newsroom copy-editing agent pass through a company-wide routing layer on their way to Claude Opus 5.5. To save setup time, a developer proposes running the pre-measurement test around that layer.

Skipping it would test the wrong path. Preserved thinking checks each `thinking` block's `signature` against the conversation sent with it, and the controls for it depend on the `thinking-binding-controls-2026-08-01` beta. A gateway or proxy between the application and the API can drop the `anthropic-beta` header or the `block_binding` field, which leaves the check not running for the request.

For that reason the `drop_block_probe.py` self-test should travel the same path that production uses, routing layer included, with a test key. If the deliberately edited replay returns no drop, the probe prints `NOT WIRED` and exits 1, and the routing layer is one of the suspects.